`client.messages.with_raw_response.create` in the Python SDK's `AnthropicAWS` client gives you a response whose headers you can read, including both Claude Platform on AWS request IDs. Calling `response.parse()` afterward yields the message itself.

```python
from anthropic import AnthropicAWS

client = AnthropicAWS()

response = client.messages.with_raw_response.create(
    model="claude-opus-5-6",
    max_tokens=1024,
    messages=[{"role": "user", "content": "Hello!"}],
)

print(response.headers.get("x-amzn-requestid"))  # AWS request ID
print(response.headers.get("request-id"))  # Anthropic request ID

message = response.parse()
print(message.content)
```

The platform-specific client is in beta.